**Q: Ran `/install-github-app` in my GitLab project. It printed a message and quit. Bug?**

That behavior is intended. The Claude Code command `/install-github-app`, which performs quick setup of the Claude Code GitHub Action, supports only repositories on github.com. When the repository's git remote points to gitlab.com or bitbucket.org, the command prints a notice and exits without starting setup.

For your project, the product to look at is Claude Code GitLab CI/CD, which covers running Claude Code from GitLab pipelines. Keep `/install-github-app` for repositories whose remote is on github.com.